# Troubleshooting Claude Tag: a silent thread or an unreachable service

These entries apply to Claude Tag sessions in Slack channels, where Claude is asked for work with an `@Claude` mention.

**Symptom: no notifications since Claude's first reply.**
The likely cause is normal operation. For longer tasks that first reply is a checklist, and Claude updates it by editing the same message. Slack stays quiet about edits, so progress produces no alert. Open the thread and compare the list with what you saw last time. More checked items mean the task is advancing.

**Symptom: the thread is still silent long after the task should have finished.**
Treat this as a stuck session. When Claude hits an obstacle it usually posts a reply saying so, which makes prolonged silence well beyond the expected duration unusual.

**Symptom: Claude says it cannot reach a system that you can open yourself.**
Your own permissions don't predict what Claude can reach, because access is configured per channel and not per person. Ask the session directly:

```
@Claude what can you access from this channel?
```

Claude lists its current reach. A missing system means this channel was never granted it. A different channel may have the access already, and an Owner or a Claude Tag admin of your Claude organization can add it.

**Symptom: an admin added a connector, but Claude hasn't mentioned it.**
A connector links Claude Tag sessions to one of your organization's systems. Claude makes no announcement in an existing thread when a new one becomes available. Reply in the thread, name the service, and ask Claude to use it.